After a fix fails on an MCP tunnel in Claude Enterprise, the first step is to read through the log lines you plan to share, because sensitive data can appear in them. Next, gather the rest of the report: the tunnel's ID, its domain, the time when the failure happened, and the output of the tunnel client's `doctor` command. The whole set, with the reviewed log lines, goes to your Anthropic account team.